When a hotel group reorganizes, its operations lead spends an afternoon clicking through claude.ai: promoting managers, removing people who left, cancelling stale invitations and reshuffling teams. A developer there wants the HR system to drive those changes.

The Admin API covers this for Claude Enterprise (claude.ai) organizations. On July 14, 2026, it added user management in beta for all of them. A script could list members, look one up by email address, change a member's role, remove members, send and withdraw invites, and manage groups and their membership. Custom roles were offered for reading.

The HR sync can find each employee by email, apply the role change or removal, and update group membership. Group and custom-role requests required the `anthropic-beta: ce-user-management-2026-07-13` header, while member and invite requests took no beta header.